**Q: My understanding is that `/demand-draft` shows me the letter in chat first and only saves a Word file after I approve it. Is that right?**

That's right. After its pre-draft gate (the checklist it runs before drafting), the demand-draft skill in the claude-for-legal litigation-legal plugin picks a template. It uses a seed doc if the plugin's `CLAUDE.md` provides one, and otherwise a soft template for the demand type. Claude then drafts in chat for your review and iterates until you approve. After approval, two files are written to the demand's `demand-letters/[slug]/` folder under `~/.claude/plugins/config/claude-for-legal/litigation-legal/`: the letter as `draft-v[N].docx`, produced with the docx skill, and a post-send checklist as `checklist.md`.